A cycling coach's training assistant keeps only the last twenty messages of each chat. During a long season analysis, the athlete chats about gear, and the message that launched the analysis slides out of the window before the numbers are ready.

The analysis is an async tool call on the Claude Messages API: the app answered it with a `tool_result` carrying `status: "running"` and will deliver the outcome later. The API doesn't track running calls itself. It reads a call's state only from the conversation. While a call is running, the call and all the results sent for it so far, progress updates included, have to stay in `messages`.

The trimming code should consult the app's own list of running calls and leave alone the `tool_use` block of each one along with every `tool_result` block that carries its `tool_use_id`.